**Q: Staging and production are separate Claude workspaces. One credential, two values of `workspace_id` in Terraform: will that work?**

Usually not. With the Anthropic Terraform provider (`anthropics/anthropic`, in beta) on the Claude API, the credential determines the workspace. `workspace_id` is optional and doesn't select one, and the provider stops when it names a different workspace than the credential's. In the normal case, then, staging and production each need a credential for their own workspace.

There is one exception, from provider version 0.2.0. An API key that isn't scoped to a workspace acts in whichever workspace `workspace_id` names, so changing that value does switch workspaces for such a key. Admin API keys don't qualify for the exception.